**Q: We use FactSet for investment research. What does Claude get from it once it's connected?**

The FactSet connector brings four kinds of content into Claude: real-time market data, fundamental analysis, earnings estimates and research insights. It is an MCP connector, one of two new ones (the other is for MSCI) that Anthropic's "Cowork and plugins for finance" announcement describes as giving Claude direct access to institutional data platforms. Anthropic says the FactSet connector is meant to enhance users' financial analysis and investment research workflows with trusted, institutional-quality data. The connection is set up from the connector directory in Claude's settings.